`@JsonClassDescription` and `@JsonTypeName` both sit on the tool class itself in the Anthropic Java SDK. The first adds a description detailing when and how to use the tool. The second replaces the default name, which is the class's simple name converted to snake case; the SDK uses the annotation's value as written. Tool classes are registered with `addTool` on the beta `MessageCreateParams` builder.

```java
@JsonClassDescription("Get the weather in a given location")
@JsonTypeName("lookup_weather")
static class GetWeather {
    public String location;
}
```

This tool is named `lookup_weather` instead of `get_weather`.